A Model Context Protocol (MCP) client may get a `tools/call` result from a server on a protocol version older than 2026-07-28, and that result carries no label saying what type it is. The backward-compatibility rule is that the client MUST read the absent label as `"complete"`. A server implementing 2026-07-28 has no such leeway: it MUST send the label, which tells the client how to parse the `CallToolResult`. The field in question is `resultType`.

```json
"resultType": "complete"
```